**`/model opus[1m]` and `/model sonnet[1m]` with pinned models**

Running `/model opus[1m]` in a Claude Code session applies the `[1m]` suffix, which selects the 1M-token context window, to whichever model `ANTHROPIC_DEFAULT_OPUS_MODEL` names. The variable itself doesn't need to carry the suffix. If Opus 4.6 is pinned as `claude-opus-4-6`, for example, the command gives that model the 1M window. `/model sonnet[1m]` does the same for the pinned Sonnet model.

```text
/model opus[1m]
```